**Q: Tried `include_inherited=all` against the Claude Tag API. Got a 400. Why?**

The parameter takes a boolean, and anything else returns `400`. Send `true` for the values that apply after inheritance, or `false` (the default) for stored values. You'd also get `400` by attaching the parameter to a request that sets up or updates a channel or workspace, since those responses always hold stored values. It belongs on `GET` requests.

Once you switch to `true`, handle one more case: a `503`, returned when the API can't read one of the levels that settings are inherited from. Send that same request again. The `400` cases need a corrected request instead. The Claude Tag API is in beta and open only to Claude Enterprise organizations.